The ID of a deleted organization webhook endpoint appears twice in the Claude API's deletion response, and the two values always match. The field to rely on is `webhook_endpoint_id`. The duplicate, `id`, is marked as deprecated. Both fields belong to the `BetaDeletedOrganizationWebhookEndpoint` object, which the beta method Delete Organization Webhook Endpoint (`DELETE /v1/organizations/webhooks/{webhook_endpoint_id}`) sends back.